**How to set up maintenance for a production agent**

Step 13, Maintain the agent, is the final step in the playbook that Anthropic's forward deployed engineering (FDE) team uses with enterprise customers. It can be followed in this order.

1. **Name an owner before go-live.** The FDE team recommends doing this ahead of launch, and the owner is usually the tech lead for the use case along with the SME (subject matter expert) lead.

2. **Give the owner the upkeep of four things.** The owner keeps the runbooks, eval suite, prompts, and rollback procedure current. This allows people other than the original build team to run and change the agent.

3. **Bring the agent into the company's existing release process.** Anthropic's engineers help the owner do this, so that changes to prompts, tools, or the model are reviewed, tested against the eval suite, and rolled out in stages, as they would be for any other production system. In some cases the engineers review release processes and governance frameworks ahead of the build and recommend changes that adapt them for agent building.

4. **Measure the live agent.** Measurement is one of the owners' two key responsibilities; the other is keeping the agent and the SOP (standard operating procedure) in step. Run sampled QA on live output, run regression evals on every change, including model upgrades, and set alerts on drift and on cost per case.

5. **Feed errors back into the tests.** When reviewers find a case the agent got wrong, add it to the golden dataset, the set of real cases with the inputs the agent sees and the outputs the work should produce. The next change is then tested against that case.

With the eval suite in place, the FDE team says, a team can treat a model upgrade as a routine change rather than a project.